The customer-inquiry-intake skill in Anthropic's Claude for Manufacturing plugin treats the drawing revision as a drawing fact. If no revision appears on the drawing or in the RFQ (request for quotation), that becomes a row in the missing register, the list of unstated fields, because the quote must state which revision it is priced to. A customer remark that a change is coming is also a missing-register row, recorded as a risk to the revision being quoted and sourced to the customer's words. Both rows go into the questions for the customer.